None of the example identifiers that a developer has seen resembles what a wind-farm operator's maintenance-log summarizer will be called, because the infrastructure team designed its own naming layout. The developer needs to grant the service Claude API access and wonders what name to enter.

In Idira Secure Workload Access (SWA), that layout is a custom SPIFFE ID template. The SPIFFE ID travels in a JWT-SVID, a short-lived token that Workload Identity Federation exchanges for an Anthropic access token. Create the federation rule with the ID that you expect from the template, then confirm it against the claims of a real JWT-SVID, decoded where the workload runs. With spiffe-helper writing the token to a file:

```bash
jq -rR 'split(".")[1] | gsub("-";"+") | gsub("_";"/") | @base64d | fromjson
 | {iss, sub, aud, lifetime: (.exp - .iat)}' "$ANTHROPIC_IDENTITY_TOKEN_FILE"
```

The `sub` claim should be the ID that the rule matches. Avoid web-based decoders, because the token is a live credential.